Noor, a data engineer, likes to launch each Claude Code session on her own machine and write its task herself. With five of them running, she loses track of which is doing what and has been flipping between windows to check.

Agent view in Claude Code fits her. It is a screen for tracking several local sessions side by side. Noor still starts each session and gives it its task herself, which is the control she wants to keep.

If she later preferred to hand over the launching as well, she would look at Projects, in public beta on Pro, Max, Ultra, Team, and Enterprise plans. In a project she sends work to one conversation, Claude starts and tracks a thread for each task, and each thread starts from the same instructions.